**Finding style rules that hurt Claude's writing**

An instruction like "sacrifice grammar" can make Claude's writing worse, and Claude Code has a check that looks for rules of that kind. The ability to find them was added on December 21, 2026, in version 2.1.354, together with a check of saved memories. Both additions were improvements to one command, the prompt audit under `/doctor`:

```
/doctor prompt-audit
```